Some products should ramp up over the coming 30 days and others should ramp down, and seasonal patterns decide which ones get flagged. Those patterns can come from the owner, in which case recommendations are weighted against them. Where a category lacks strong user data, an industry benchmark such as "Q1 is strong for tax services" fills in. Claude does this work in the seasonality step of content-strategy, a skill in Anthropic's Small Business plugin.